**There are two `mcp-client` beta versions. Which goes with adding an MCP server in the middle of a conversation?**

Either one, but only one per request. Adding an MCP connector server partway through a conversation is a beta capability of the Claude Messages API, and it takes exactly two headers: `inline-tools-2026-09-15`, plus your pick of `mcp-client-2026-09-15` or `mcp-client-2026-11-21`. Don't send both `mcp-client` values, and confirm that the platform you call Claude through accepts the one you chose. In the Python SDK, with a model such as `claude-opus-5-6`, that looks like:

```python
betas=["inline-tools-2026-09-15", "mcp-client-2026-09-15"]
```

With those in place, an appended system message makes the server's tools available, and the `tools` array needs no edit.